**I've been writing Python for years and my project has plenty of `.pyi` files next to the regular modules. A colleague told me Claude Code's pyright-lsp plugin only looks at `.py` files. Is that right?**

No, your colleague is mistaken. The pyright-lsp plugin, which brings the Pyright Python language server to Claude Code, lists two supported extensions in its README: `.py` and `.pyi`. Both kinds of file in your project fall within what it covers, so the static type checking and code intelligence it provides are not limited to `.py` modules. Those two are the complete list that the README gives; no other extension is named. The plugin is one of Anthropic's own, kept under `plugins/pyright-lsp` in the `anthropics/claude-plugins-official` GitHub repository.